Two bugs sit in the same report at a fitness app company. A stand-in record still shows the values from the day it was written, and when the real event finally came in, both appeared side by side.

Both have a rule in the daily Security posture check of the Compliance API on Claude Platform. The record is a row 10 placeholder: it represents an attestation that the Security posture endpoint shows while the stored Activity Feed data has no matching activity. On each run that shows the attestation, update the placeholder's `status` and `state`. When an activity arrives whose `created_at` equals the placeholder's `attested_at`, replace the placeholder with that activity. Compare those two values as times, not as strings.